The value `'ask'` in `evaluated_permission` tells a Claude Managed Agents handler which tool-use events need a `user.tool_confirmation`. It appears on calls to `always_ask` tools and also on calls to `auto` tools for which the server reached no determination. Calls that the server denied under `auto` carry `'deny'` instead, and confirming one of those returns a 400. A handler should therefore test this per-event value and not the policy that was configured. The TypeScript condition:

```ts
if (
  (event.type === 'agent.tool_use' || event.type === 'agent.mcp_tool_use' || event.type === 'agent.custom_tool_use') &&
  event.evaluated_permission === 'ask'
) {
  // send user.tool_confirmation
}
```